`stream=False` in the Python ticket routing example for the Claude API means the response is not streamed. The example has no use for streaming, because its code parses the whole response at once to pull out the ticket's summary and intent. In the call below, `client` is an `anthropic.Anthropic()` instance and `classification_prompt` holds the prompt.

```python
message = client.messages.create(
    model="claude-haiku-5-5",
    max_tokens=2048,
    output_config={"effort": "low"},
    messages=[{"role": "user", "content": classification_prompt}],
    stream=False,
)
```